**My federation rule's audience is `https://api.anthropic.com`, which I thought was what the Claude Platform MCP tunnel Helm chart uses by default. The setup Job's token exchange still fails.**

The chart's default has no scheme: it is `api.anthropic.com`, without the `https://` prefix. Your rule and the chart are using different strings. The setup Job authenticates to the Tunnels API by exchanging an OIDC JWT through that federation rule, and audience is one of the things that can make the exchange fail. Set the chart value `api.wif.audience` to `https://api.anthropic.com` so that it matches the rule. This concerns the Helm chart for MCP tunnels, which are in research preview on Claude Platform.